Creating, fetching, deleting, deploying and duplicating a voice agent each has its own tool: `agents.create`, `agents.get`, `agents.delete`, `agents.deploy` and `agents.duplicate`. Alongside them are `agents.calls.list` for calls, `agents.config_structure.get` for the config structure, `agents.graph.get` and `agents.graph.replace` for the graph, and two fix tools, `agents.apply_prompt_fix` and `agents.apply_stack_fix`. All of these agent management tools are among those listed for the Speko plugin in the Claude marketplace.